The operations director of an engineering consultancy is planning how to bring Claude to more teams, and each list of updates leaves her unsure which items affect her plan. Anthropic described this problem on its page for the webinar "Claude Rearview Roadmap Review: December 2026." According to Anthropic, Claude ships across chat, Cowork, Claude Code and the Claude Platform every month, and "release notes can't tell you which changes matter for your org." Anthropic also said that a rollout plan depends on knowing what has changed and what matters the most. Its answer was the webinar itself, scheduled for December 17, 2026: a live look back with the Anthropic product team at what shipped, including what each change means for admins and users.